Continuous monitoring of entities, markets and portfolios, together with credit assessment that is more rigorous and consistent, is the outcome one Claude marketplace listing says it supports. The mechanism it names is a single interface holding both structured and unstructured credit inputs, which it credits with making data-to-insight workflows faster. That listing belongs to Moody's Credit MCP.